**Calling an MCP tool by hand and viewing its output**

To call an MCP server's tool through a form, and to see returned images, embedded resources and structured content rendered natively, use the Tools tab in the MCP Inspector web client. The Inspector turns the chosen tool's input schema into form fields and shows the description and annotations with them, and **Execute Tool** sends the call. Three items show up only on modern-era servers, as opposed to legacy-era ones: the mirrored `Mcp-Param-*` headers, the excluded tools and the separate panels for `-32602` errors.